**Q: My understanding is that Semgrep's noise filtering removes about a fifth of alerts at the start and can improve later. Is that accurate?**

Yes. Noise filtering is the Semgrep feature that analyzes security alerts to separate true issues from false positives, and Anthropic's case study says it reduces alert volume by 20% out of the box and up to 40% over time. It belongs to a set of Semgrep features powered by a variety of large language models, including Claude. Semgrep measures the feature's accuracy against findings that have already been classified. Staff Engineer Bence Nagy explained: "For our noise filtering feature, we've built evaluation suites containing thousands of pre-classified security findings to measure accuracy precisely."